**The `break` statements of the Managed Agents tool loop (Python)**

`break` ends the Claude Managed Agents reference loop normally in two cases. One fires at connection time:

```python
if (await sessions.retrieve(session.id)).status == "terminated":
    break
```

The other depends on `done`, the flag for a finished turn. It becomes true on a `session.status_idle` whose `stop_reason.type` is not `requires_action`, and resets on a later `session.status_running`, `user.message` or `user.define_outcome`. After leaving, the loop cancels each task that remains. Send the `user.message` before starting it, or a finished earlier turn ends it at once. It needs the beta API, Python 3.11+ and `anthropic` 2.19.0+.